**I've used curl against the Claude API for a while and always added `anthropic-beta` myself. Do I still have to pass that header when fetching an agent with `ant`?**

No. In the Anthropic CLI (`ant`), beta resources sit under the `beta:` prefix, and the CLI sends the right `anthropic-beta` header for them automatically. This is enough:

```sh
ant beta:agents retrieve --agent-id agent_01...
```

The resources under `beta:` are agents, sessions, environments, deployments, vaults and memory stores, so the curl habit of supplying the header can be dropped for all of them. The exception is when you deliberately want to override the header that `ant` would choose. For that, pass `--beta <header>`.